**Reply to a forum post: "Planning a research pipeline with the advisor tool"**

*The post asked whether hundreds of research prompts can use Claude's advisor tool, what prompting they need, and why a token count looked low.*

Your setup is an executor model consulting `claude-opus-5-6` through the beta tool type `advisor_20260301` in the Messages API. It's in beta on the Claude API, Claude Platform on AWS and Claude Models on Google Cloud (Anthropic managed).

On volume: batch processing is supported, and `usage.iterations`, the per-iteration token breakdown, is reported separately for every item.

On prompting: start with nothing extra. The tool ships with a description that nudges the executor to call it near the start of complex tasks and when it runs into difficulty, which is typically enough for research. Under-calling shows up in some domains, coding in particular, so revisit the system prompt if the pipeline later writes code.

On the low count: token counting returns only the executor's first-iteration input tokens. To approximate the advisor's side, count the identical messages with `model` set to `claude-opus-5-6`, using `client.beta.messages.countTokens()` in TypeScript, `client.beta.messages.count_tokens()` in Python, `ant beta:messages count-tokens` in the CLI or `POST /v1/messages/count_tokens`. The result is rough.

You also mentioned context editing. `clear_tool_uses` is not fully compatible with advisor tool blocks. `clear_thinking` should use `keep: "all"`, since other values cause advisor-side cache misses, a cost problem that doesn't affect the advice. With thinking on and no explicit configuration, Opus models before Claude Opus 4.5, Sonnet models before Claude Sonnet 4.6 and Haiku models through Claude Haiku 4.5 default to `keep: {type: "thinking_turns", value: 1}`, which triggers those misses.